# Code review: a hand-written release step for a Claude Code plugin

**Change under review.** The marketplace lists `secrets-vault` with the relative-path source `./plugins/secrets-vault`. The release notes propose this step:

```bash
git tag v2.1.0
```

**Comment 1: the tag name is in the wrong form.** Claude Code plugin releases are tagged `<plugin-name>--v<version>`, with the version equal to the `version` field in that commit's `plugin.json`. The name prefix is what allows this marketplace repository to hold several plugins whose versions advance independently. The corrected line:

```bash
git tag secrets-vault--v2.1.0
```

**Comment 2: confirm who runs this, and where.** The tag belongs on the repository that the plugin's source in `marketplace.json` points at. A relative path points into the marketplace repository, so the marketplace maintainer creates this tag. If the entry used a `github`, `url`, or `git-subdir` source instead, the plugin's author would tag the plugin's own repository.

**Comment 3: plain `git tag` is allowed, with an obligation.** Creating the tag directly works, but then it is on you to keep `version` in `plugin.json` and in the marketplace entry in sync.

**Comment 4: consider the built-in command.** Run from the plugin directory, `claude plugin tag` does that comparison for you whenever the directory is inside a marketplace checkout. It also validates the plugin, requires a clean working tree under the plugin directory, and refuses to proceed when the tag already exists. All of these checks happen before any tag is created.

**Verdict.** Changes requested. Either fix the tag name and add a manual version check, or replace the line with `claude plugin tag --push`.